**How to Report a Problem at Code with Claude**

These steps follow the Code of Conduct for Code with Claude, the conference in San Francisco, London and Tokyo.

1. **Call local authorities immediately if a life is at risk.** For a life-threatening emergency, dial 911 in the United States (San Francisco), 999 in the United Kingdom (London), or, in Japan (Tokyo), 110 for police and 119 for ambulance and fire.

2. **Decide whether to speak up yourself.** A witness who feels comfortable doing so may tell the person that the behavior is inappropriate and ask them to stop. This step is optional.

3. **Contact staff as soon as possible** if the behavior continues or you are uncomfortable speaking directly. Staff are at the registration desk at the main entrance throughout the conference, and the email address is codewithclaude@regsvc.com. You can report personally or anonymously. A staff member will immediately address the issue and take appropriate further action.

4. **Know how a personal report is taken.** Staff make sure that you are safe and cannot be overheard, and they may involve other staff so that the report is handled properly. They ask what happened once you are safe. You may bring someone for support. You will not be asked to confront anyone, and your identity will not be disclosed to the individual involved or to other attendees.

5. **Ask for further help if you want it.** The conference team can help you contact venue security, local law enforcement or local support services. It can also provide an escort or other assistance to help you feel safe for the remainder of the conference.